Marta, a finance partner at a manufacturing firm, will present a cost analysis on Friday that decides whether a production line expands. She also sends quick one-off numbers most days. She wonders when a review is worth the time and what to do with the outcome.

The tips in the `/validate-data` skill of Anthropic's Data Analyst plugin answer both questions. It advises running `/validate-data` before any high-stakes presentation or decision, which covers Friday. It says even quick analyses benefit from a sanity check, because "it takes a minute and can save your credibility". If the validation finds issues, the advice is to fix them and re-validate. The skill also recommends sharing the validation output alongside the analysis to build stakeholder confidence.

The command generates a confidence assessment and improvement suggestions. Marta runs it, corrects any issues, runs it again, and attaches the output to her deck.